On an offer call last spring, a candidate pointed out that the slides said "Senior Analyst" while the letter said "Analyst II," and the email gave a different start date. Olu, the recruiter, had written the three pieces on three different days.

In Claude Cowork, the way to avoid this is to ask for related outputs together. When Olu names the candidate email, the filled offer, and the deck in one prompt, the three agree on title, numbers, and start date because they were written together. His request reads:

```
Put together the offer package for our finalist. Fill out the offer fields for my review, draft a warm email to the candidate that sets up the call, and build a short HTML presentation I can screenshare on the offer call covering the role, the numbers, and why we're excited about them.
```

Claude draws the terms from the files in his working folder.